**Q: Code review question: a colleague's Managed Agents config has `workflows` enabled, and the system prompt is just "You are a research assistant." Is anything missing?**

Yes, a line that says when to start a workflow run. In Claude Managed Agents (beta), enabling dynamic workflows gives the agent the ability to start runs, but the agent should also be prompted to use it. No API call starts a run; the agent writes the workflow and makes that decision. An agent with workflows on should therefore always have such a line in its `system` prompt:

```text
You are a research assistant. When a task means checking many sources, start a workflow run that reads them in parallel and combines the findings. Check one or two sources yourself, without a run.
```

Keep runs to tasks that need them, since every agent in a run uses tokens.